A management consultant is preparing a workshop for insurance executives. One of them has asked a pointed question in advance: when a carrier brings AI into its intake process, does it read incoming requests faster, or does it manage to read more of them?

AIG's experience, as reported in Anthropic's case study "Reinventing commercial underwriting," shows both. The tool involved is Underwriting by AIG Assist, which AIG built in collaboration with Anthropic. Where it was deployed, it cut submission review time by more than 90% and enabled review of 100% of applicable submissions. The second figure answers a problem that AIG identified in 2023, when it lacked the resources to review every applicable submission. The consultant should keep two qualifiers on her slide: the results hold "where deployed," and full coverage refers to applicable submissions. She should also attribute the numbers to Anthropic's case study.